An MCP (Model Context Protocol) client may get a `tools/list` result from a server built on a protocol version older than 2026-07-28, with nothing in it that states the result's type. For backward compatibility, the client MUST then assume `"complete"`. A server on version 2026-07-28 has no such leeway: it MUST send the type, since clients use it to determine how the result object is parsed. The field that carries it in `ListToolsResult` is `resultType`.